**Questions and answers about droplinked in the Claude marketplace**

*What is droplinked, as Claude users meet it?*

It is one of the plugins in the Claude marketplace. Users turn to it to find products and to check them, across the network of merchants that droplinked operates under the description "KYB-attested."

*What kind of access does the plugin offer?*

The marketplace listing labels it "Read-only agentic-commerce discovery." The access it describes is therefore read-only, and the job it names is discovery.

*How many tools come with the droplinked plugin?*

There are seven. Grouped by the verb that starts each name, they fall into three sets:

| Prefix | Tools |
|---|---|
| `find_` | `find_inventory`, `find_merchant`, `find_affiliate_programs` |
| `get_` | `get_feed`, `get_brand_attestation_status`, `get_trust_fabric_stats` |
| `verify_` | `verify_brand_attestation` |

*Which tools mention brand attestation?*

Two do: `verify_brand_attestation` and `get_brand_attestation_status`.

*Whose merchants does the plugin cover?*

The listing ties both discovery and verification to droplinked's KYB-attested merchant network. Its full opening line reads, "Discover and verify products across droplinked's KYB-attested merchant network."

*How does someone start using it?*

The droplinked page in the marketplace, at https://claude.com/marketplace/plugins/droplinked, has an "Add to Claude" link that opens in a new tab.